**Some of our customers linked with no spend cap at all. If I send a homepage change on our live Linked billing app to review, do they get forced down to $50?**

They don't. An organization that's already linked keeps its cap setting throughout the review, whether that's above $50 USD or no cap. What changes is who can make a new connection. From the time you send the change until Anthropic approves it, **Who can link** returns to **Test users only**. The Claude Console shows the **Test users** list again with its earlier members, and you can add or remove people. If a customer changes a cap in that period, the testing rules apply, with $50 USD as the maximum. Linked billing is in beta as part of Claude Platform OAuth.